**Will I see the actual words people typed and Claude's replies, or just metadata? Comparing OpenTelemetry with the Compliance API.**

Compliance API session transcripts, available to Claude Enterprise organizations, contain the user prompts and the assistant responses. That is true of local sessions, which run on users' machines, and equally of remote sessions, which run in the cloud.

OpenTelemetry logging for Cowork and Claude Code can carry prompts and responses as well, with one condition: what arrives is subject to the content-capture settings. An admin configures those settings along with the OTLP endpoint that receives the stream. So if conversation text is absent from your OpenTelemetry collector, review the content-capture configuration with that admin first.